**A conversation about generating a very long manual with Claude Opus 4.7**

"I want one response of about 200K tokens," Priya said. "The input is 600K tokens of engineering notes and screenshots. Can Claude Opus 4.7 do it?"

Tomás began with the input. Claude Opus 4.7 has a 1M-token context window and accepts text and images, so the material suited the model. The manual would come back as text, the model's output type.

"The output is the obstacle," he said. "On the synchronous Messages API, Claude Opus 4.7 stops at 128K tokens. Use the Message Batches API with the `output-300k-2026-03-24` beta header, and the ceiling becomes 300K. That higher limit is in beta."

Priya asked about cost. Standard Claude Opus 4.7 rates are $5 per million input tokens and $25 per million output tokens, Tomás explained, and the Batch API halves both. At $2.50 and $12.50, her input would cost $1.50 and her output $2.50, or $4.00 in all.

"Would a cheaper model work? Claude Sonnet 5.6 is $2 input and $10 output per million tokens."

"It has the same 1M context and 128K max output, but it isn't among the models listed for that header," Tomás said. The list covers Claude Opus 5.5, Claude Opus 5, Claude Opus 4.8, Claude Opus 4.7, Claude Opus 4.6, Claude Sonnet 5.5, Claude Sonnet 5, Claude Sonnet 4.6 and Claude Haiku 5.5.

"Claude Haiku 5.5 is there," Priya said. Its pricing starts from $0.10 input and $0.50 output per million tokens, and it also has a 1M context window. She added it to her trial alongside Claude Opus 4.7.